**MCP Sampling: handling a declined request**

Sampling in the Model Context Protocol (MCP) lets servers request model generations through clients, and there SHOULD always be a human in the loop who can deny such a request. When the user declines, the client does not need to replay the initial call with an error message. The reason is the `InputRequiredResult` pattern, in which the server is not waiting for a response. This rule appears in protocol version `2026-07-28`, the same version that marks Sampling as deprecated.